Hana maintains a customer-support chatbot and wants to add a request setting that condenses the conversation by summarizing it. Before she sends it, she needs to know whether the model she has chosen will accept that setting at all.

The beta Models API of the Claude platform answers this with the `BetaCompactionCapability` object. It reports whether a model accepts the top-level `compaction` request parameter, and it carries one entry per supported `compaction.type` value. Its `summarize` entry says whether the summarize compaction type is supported, and a separate `supported` boolean covers compaction overall. With illustrative values:

```json
{
  "summarize": { "supported": true },
  "supported": true
}
```

Hana reads the overall `supported` flag for the `compaction` parameter, then checks `summarize.supported` for the specific type she plans to use.